The Zoom Video SDK for Linux has the following system requirements, as listed by the `video-sdk/linux` skill in the partner-built Zoom plugin for Claude. The operating system is Ubuntu 20.04+, Debian 11+ or a compatible one. The architecture is x64, which is recommended, or ARM64. The compiler is GCC 9+ or Clang 10+, and CMake must be version 3.14 or later. Qt5 is bundled with the SDK, and the skill warns not to install system Qt5.